**Q: Our Claude Security job in GitHub Actions went red on a pull request, but we could still merge. Why?**

A failed job stops a merge only when it is set as a required status check. In the sample pull request workflow for the Claude Security plugin for Claude Code, the job to require is the first one, `claude-security`. The second job, `claude-security-fixes`, drafts suggested fixes after the first has ended. The `claude-security` job fails unless the scan's verdict is `pass`, or the run passes without producing a verdict, which appears as `skipped`. The `fail_on` input sets which findings fail the job: `confident-high`, `high` (the default), `medium`, `any` or `never`.